After 50 or more prior permission prompts, people blocked roughly 5% of dangerous commands, down from about 17% near the start of a session. No such decline appeared for the classifier that reviews tool calls automatically; its block rate held steady however long the session ran. Anthropic reported this pattern in August 2026 from its 1,053-tester controlled study comparing manual approval with Claude Code's auto mode.